**Every request in our Claude API pipeline is a short system prompt plus a different customer ticket. Why does my caching estimate come out so tiny? I thought caching was always the big win.**

Your estimate is probably honest. Prompt caching reprices input that repeats unchanged across requests, and the unique payload of each request, your ticket text, can never be cached. A workload made mostly of payload has a small caching ceiling (the most caching could save). So does one that is already well cached.

To check the figure, use two inputs together. The measured `uncached_input_tokens` tells you how much input misses the cache now. A profile of how your code builds requests tells you which share of that is a stable, shared prefix. Only that share belongs in the ceiling.